**Removing a plugin accepted during a Claude Code cloud session**

A plugin accepted from a suggestion card in a Claude Code cloud session remains active once that session is over, because it was enabled for the whole claude.ai account. Removal happens on the plugin's own page on claude.ai. To get there, open the plugin from the card in the conversation and choose **Manage**. The action being reversed is the one performed by the card's **Add** button.